**Public code filtering and attribution in Claude Code**

Public code filtering and attribution capabilities are not currently on the Claude Code roadmap. Some customers use BlackDuck for code scanning, although feedback on its cost and on its false positives has been mixed. Anthropic is aware that the gap is a blocker for scaling Claude Code to more users and is looking into solutions.